**First move after an MCP tunnel install stops at setup**

The right fix for a failed MCP tunnel setup in Claude Enterprise depends on what the setup component logged. With Helm, `kubectl -n mcp-tunnel logs job/mcp-tunnel-setup` prints that log (substitute your install's name for `mcp-tunnel` if it differs). A status like 401 after `registering certificate` selects the remedy. Most errors end with rerunning setup once the cause is gone, although some call for a different step. The line that carries the cause is `init failed`.